**Questions admins ask about Plugins & skills in Claude (Team and Enterprise plans)**

**We fixed a bug in a manually uploaded plugin. Must we delete the old one first?**
No. Upload the file to the manual marketplace under the same plugin name and it is saved as a new version. Earlier versions aren't deleted.

**Where do we see those versions?**
Go to the "Inventory" tab of Organization settings > Plugins & skills and click the menu button at the end of the item's row. Version history is there, along with details and files and the controls for default and group access. Files of user-created items aren't shown.

**How do we find one item in a long list?**
Search by name or apply the Source, Audience and Type filters. Source can be Your organization, Organization library or a specific marketplace, and organization-managed skills are under Organization library. Type separates skills from plugins.

**Is there anything ready-made for legal or finance teams?**
Anthropic provides built-in plugin marketplaces for functions like these. On the "Marketplaces" tab, click "Add," choose "Add marketplace," select "Browse Anthropic sources," and click "Add" on each one that everyone in the organization should see. They carry readable names, such as "Knowledge Work," in place of repository slugs.

**Why did skills and plugins vanish from Claude Code?**
Check whether Skills was turned off for the organization. That stops the sync to Claude Code and removes what had already synced. Turning off Cowork has no effect on the sync.

**Can we stop that sync and keep everything in Claude?**
Yes. Set `syncClaudeAiSkills` and `syncClaudeAiPlugins` to `false` in Claude Code managed settings.